A freelance web developer named Tomás has inherited a client's booking site, along with the client's OpenReplay account full of session recordings and usage data. The client has asked him whether any ready-made add-on connects that data to Claude, and where it can be found.

One is listed in the Claude Marketplace under the name OpenReplay. The address is https://claude.com/marketplace/plugins/openreplay, and the page describes the plugin as a way to query and explore replays and analytics. It fits the client's request because it works on OpenReplay data and is built to be added to Claude.

Tomás sends the client that link and points out the "Add to Claude" button on the listing, which opens in a new tab. That button is how the OpenReplay plugin gets added to Claude.